Claude Cowork, a mode of the Claude desktop app, rests on one mental model above all: delegating, not just chatting. The user describes an outcome and hands over an entire piece of work, which can include context-gathering, analysis, file production and tool use. Claude then plans the work, executes it and delivers the whole thing completed.